**Requests blocked until a reset time**

Subscription plans come with a usage allowance that rolls over time. Once it is spent, Claude Code stops sending further requests and tells you when access returns. The time after `resets` marks the end of the block, and the wording identifies which limit was hit: `You've hit your weekly limit · resets Mon 12:00am`, `You've hit your Opus limit · resets 3:45pm`, `You've hit your Sonnet limit · resets 3:45pm`, or `You've hit your session limit · resets 3:45pm`.